**Running two MCP tunnel installs side by side**

Some Claude Enterprise MCP tunnels have no in-place upgrade. When a tunnel's page in **Organization settings > Tunnels** carries the banner "This is a beta tunnel", it runs Helm chart 2 (or earlier) or the research preview's Docker Compose file, and the way forward is a replacement. For a while, then, an old install and a new install exist together, and the old one has to stay healthy.

Names keep the two apart. The old install has its own name, `mcp-tunnel` by default. The new install alone takes the name `mcp-tunnel-3`, substituted for `mcp-tunnel` in every setup step and command, and its files live in a separate directory. It is built beside the old one by following the Helm or Docker Compose setup as far as the test tool call.

The old install's chart is never changed. Pointing it at chart 3 is dangerous because Argo CD and `helm template` have nothing that would stop chart 3 from replacing the running install.

Leaving the chart alone is different from ignoring the old tunnel. Its server certificate expires after 90 days, so the operator confirms that renewal is running, on Helm or on Docker Compose, for as long as the overlap lasts.

The naming rule reverses at removal time. Stopping the old tunnel is done once per install, using that install's own name. A removal command that mentions `mcp-tunnel-3`, or that is run from the new install's directory, acts on the new install.